Pulling token usage and cost data for a Claude Console organization calls for an Admin API credential. The developer has a choice: authenticate with an access token that carries the `org:admin` scope, use a Console Admin API key, or supply another Admin API credential. Any of them authenticates the organization's requests to the Usage and Cost Analytics API, which is in beta.